Lucía wrote a cleanup script for her university cluster, where several Claude Code versions sit side by side on a shared network drive. The script lists running processes, finds none using the oldest version, and removes that directory. A researcher on another node then loses a session.

The check in her script is too narrow. A machine can't see processes running on other machines, so looking for running processes before deleting isn't enough on shared storage. A Claude Code session reads parts of its executable from disk throughout its work, and it crashes when the file disappears. On Linux the shell shows this as a `Bus error`.

The rule for network storage is to delete an old Claude Code version only when no machine can still be running it. Lucía should leave each version's directory in place until that holds for every node that mounts the drive.